**Files scattered across Downloads and Desktop**

Olu manages a regional team selling solar installations. This week's deal export is in Downloads, last week's write-up is on the Desktop, and the PDF defining each sales stage is somewhere else. He wants Claude Cowork to use all three and leave the results where he can find them.

The answer is a working folder. Olu drags the files into one folder on his machine and points Cowork at it:

```
Pipeline / 2026-W17
  pipeline-export-W17.xlsx
  review-doc-W16.docx
  stage-exit-criteria.pdf
```

The folder name then appears in Cowork's chat bar. Cowork reads the pipeline export, last week's review doc and the stage definitions from that folder, and it writes the scored sheet and the new review doc back to the same place.